A car-wash chain's reporting agent was blocked when it tried to save a summary file. The developer loosened the approval rules twice and the block remained. The recorded event offers no hint about which rule was responsible.

No rule was. In Claude Managed Agents, when an agent names a tool that isn't enabled in its session, the server denies the call without evaluating any permission policy. The tool-use event shows `evaluated_permission: "deny"` and has no `evaluation` object, the part that normally names the policy behind an outcome.

Changing `permission_policy` cannot help, because the policy is never consulted. If the agent should have the tool, enable it in the toolset's `configs`:

```json
{
  "type": "agent_toolset_20260401",
  "default_config": { "enabled": false, "permission_policy": { "type": "auto" } },
  "configs": [
    { "name": "read", "enabled": true },
    { "name": "write", "enabled": true }
  ]
}
```